**Who tracks event subscriptions, and what arrives**

When a Model Context Protocol (MCP) client watches upstream events, it is the client that owns the canonical list of what it has subscribed to. It asks for an event type by giving a name and arguments, written `(name, arguments)`. What comes back each time something happens has five fields: `eventId`, `name`, `timestamp`, `data` and `cursor`. SEP-3415 (created 2026-10-05) calls this an event occurrence, part of the Events extension for protocol revision `2026-07-28` and later.